**`claude-sonnet-5-6` compared with `claude-opus-5-6` on price**

Sonnet 5.6, model ID `claude-sonnet-5-6`, is billed at exactly 50% of the `claude-opus-5-6` rate in both directions. Input is $2.00 per 1M tokens against $4.00, and output is $10.00 per 1M tokens against $20.00. On the Claude API it is the suggested model for high-volume production work, with document summarization as a typical case. A call in the Python SDK:

```python
standard_response = client.messages.create(
    model="claude-sonnet-5-6",
    max_tokens=16000,
    messages=[{"role": "user", "content": "Summarize this document"}]
)
```